**I never set `access_type`, so why does my Claude API user profile say "application"?**

*I posted to `/v1/user_profiles` with only a name and some details, and the response has a value I didn't send. Did something go wrong?*

Nothing went wrong. `access_type` is optional in Create User Profile, and leaving it out gives the default, so the response shows `"access_type": "application"`. That value means the profile represents an individual end-user of the product your platform builds on the Claude API.

The other value is `passthrough`, for a profile that identifies a company your platform resells Claude access to. For that case, send it explicitly:

```json
{
  "access_type": "passthrough",
  "name": "Example User"
}
```

With `passthrough`, `name` is the name of that company.